Every `display` value for thinking on the Claude API leads to an identical bill. The `display` value affects whether the text of Claude's thinking, its reasoning before an answer, is visible in the response. The tokens Claude spent on that reasoning are charged as output tokens in both cases, shown or hidden. When a response contains a summary of the thinking, the work of writing that summary is free, and the charge covers the full thinking behind it.